A reviewer with write access who wants their sign-off to count toward a pull request's required approvers under Claude Approvals has two ways to give it. One is a GitHub review. The other is a comment:

```
@claude approve
```

Either way, the commit matters: the sign-off must sit on the newest commit, or on an older one that continues to count. An approval that meets those terms can be counted by Claude Approvals against the rules in `.claude/approvals.yml`.